An engineer at a recipe-app startup is writing an AWS policy and needs to name one particular Claude workspace in it. All she has is the ID that her code already sends with its requests, and she is unsure how to turn that into an AWS resource name.

On Claude Platform on AWS, a workspace is identified by an ARN of this form:

```text
arn:aws:aws-external-anthropic:{region}:{account-id}:workspace/{workspace-id}
```

The `{region}` part is never left empty. It holds the region to which the workspace is bound. The `{workspace-id}` part is the tagged workspace ID, which starts with `wrkspc_`. That is the very value her app passes in the `anthropic-workspace-id` header, so she can copy it from her request code. She fills in the workspace's region, the account ID and the `wrkspc_...` value to complete the ARN.